# Lab: observe what an `ant` CLI admin sign-in changes

In this exercise you obtain the `org:admin` OAuth token that the Workload Identity Federation (WIF) endpoints of the Claude Admin API require. You need the admin role, the latest `ant` CLI and two terminals. Terminal A is reserved for administration, because the commands alter its environment variables. Terminal B is your everyday shell.

**Part 1: record the starting state.** Run `ant profile list` in terminal A and write down the profile marked with an asterisk. That is the active one.

**Part 2: sign in.** Stay in terminal A:

```bash
unset ANTHROPIC_API_KEY
ant auth login --profile admin --admin
export ANTHROPIC_AUTH_TOKEN=$(ant auth print-credentials \
  --profile admin --access-token)
```

*Why does `unset` come first?* While an API key is set, the SDK and the CLI authenticate with it and leave the token unused. Once the key is gone and the token is exported, both send the token on every call from this shell, regardless of the active profile. Make your Admin API requests here.

**Part 3: consider terminal B.** The `--admin` flag added `org:admin` to the usual scopes, widening the session from one workspace to the organization. The sign-in also made `admin` the active profile, and terminal B uses it too. Clients there that rely on the active profile, such as `ant`, can now run as an admin.

**Part 4: handle expiry.** Interactive tokens are short-lived. On a 401, repeat the `export` command. Should the 401 persist, repeat the `ant auth login` command you used and then the `export`.

**Part 5: clean up.** Undo what the sign-in changed, including switching back to the profile from Part 1.